**I have a research question and no reading list yet. What can Claude actually do for a literature review?**

Claude can serve as your research assistant from the first search onward. You tell it your research question, and it searches a database that you have connected, such as PubMed, for papers that bear on it. Next it helps you decide which of those papers matter most, so you know what to read. Once you start reading, you upload each paper and work through it, and Claude organizes the findings as you go. An empty reading list is a fine starting point, because the connected database supplies the candidates.